On a borrowed workstation in a university lab, Tomasz starts Claude Code for the first time and waits for a sign-in page that never appears. He is about to retype the long login address by hand.

Claude Code has a shortcut for this case. When the browser doesn't open automatically during login, pressing `c` copies the login URL to the clipboard. Tomasz pastes it into his browser and signs in there.

A second snag can follow. After sign-in, the browser may display a login code instead of redirecting back. Tomasz then copies that code and pastes it into the terminal at the `Paste code here if prompted` prompt. He knows it worked when the terminal shows `Login successful` and prompts him to press `Enter` to continue.